A developer building a chat bridge for Claude Code needs some way to fill the sender allowlist in the first place, and pairing is one working approach. Complete code for it sits in the `anthropics/claude-plugins-official` repository on GitHub, in the `external_plugins/telegram` and `external_plugins/discord` directories. These are the Telegram and Discord channels, which check the sender of each direct message against an allowlist started through pairing. Channels are in research preview; a Team or Enterprise organization has to enable them before use.